Priya maintains backend services in Go and wants Claude to be able to call a function she wrote. She isn't sure what shape that function must have, and she expects to unpack raw JSON arguments by hand.

The MCP Go SDK (`github.com/modelcontextprotocol/go-sdk/mcp`) has her write a tool handler instead. MCP, the Model Context Protocol, lets a server expose tools, which are functions the LLM can call with user approval. The handler is the function that actually executes a tool's logic. It takes a context, the call request, and a typed struct carrying the tool's arguments:

```go
type ForecastInput struct {
	Latitude  float64 `json:"latitude" jsonschema:"Latitude of the location"`
	Longitude float64 `json:"longitude" jsonschema:"Longitude of the location"`
}

func getForecast(ctx context.Context, req *mcp.CallToolRequest, input ForecastInput) (
	*mcp.CallToolResult, any, error,
)
```

Inside the function body, Priya reads `input.Latitude` and `input.Longitude` as ordinary `float64` fields. The handler has three return values: a `*mcp.CallToolResult`, an `any`, and an `error`.